Being able to "focus on increasing intelligence rather than model-specific plumbing" was the benefit one founder claimed for a design choice: building a product's environment for large language models (LLMs) from the start and counting them as stakeholders in the infrastructure. The product is the workflow automation platform CodeWords, and the claim came from Agemo co-founder Osman Ramadan.